**Q: Can't I just switch to a cheaper Claude model, watch the bill drop, and skip building tests?**

A smaller bill alone won't tell you whether you saved money or broke something. Without an eval, test suite, or outcome check on your LLM calls, Claude API savings cannot be told apart from quality regressions. A cheaper model that fails still bills its tokens, then the retry.

Tradeoffs, which are budgets, effort, model choice, and multi-model architectures, therefore wait for an eval. Free wins are safe to propose regardless: prompt caching, input-token hygiene, loop hygiene, output-token hygiene, and batch processing lower spend without lowering output quality. A cost audit states the missing eval prominently and asks what outcome check you can provide.